An inherited repository for a theatre's box-office tools holds two things to upgrade: a seating-question bot that calls Claude Sonnet 3.7 through the Messages API, and a season-report agent built on Claude Managed Agents. The new developer assumes one procedure brings both to Claude Sonnet 5.6.

They follow different procedures. The Claude Sonnet 5.6 migration steps cover Messages API code, while Claude Managed Agents has its own steps for moving an agent to a new model.

The bot's model predates Claude Sonnet 4. Any Sonnet model that old, Claude Sonnet 3.7 included, uses the steps for Claude Sonnet 4 (`claude-sonnet-4-20250514`). On that path, thinking is always on in Claude Sonnet 5.6, and thinking budgets, sampling parameters, prefill and forced tool use return errors.